A claude.ai sign-in, a Console sign-in, and an API key all fall under one provider name in Claude Code when the traffic goes to the Anthropic API on Anthropic's own host. An administrator who permits that route on a managed machine adds `"anthropic"` to the `allowedProviders` list, which requires v2.1.285 or later. Limiting the sign-in too takes a companion setting, either `forceLoginMethod` or `forceLoginOrgUUID`, set together with the provider list.